How wide should the text columns be? A developer at a solar-installation company is designing a job-history table for an agent that assesses hundreds of roof surveys, and wants to store the title and blurb of each batch and of each step within it.

The agent is built on Claude Managed Agents (beta), where each batch is a dynamic workflow run (the agent's mechanism for work with many pieces) and its steps are phases. The server cuts run names and phase names to 64 characters, and cuts descriptions to 256 characters. Longer text is shortened, and these lengths are server-set, not configurable.

Columns of 64 and 256 characters therefore fit the values. Because a long name loses whatever exceeds 64 characters, two wordy names can end up looking alike, so the table should identify a run by its `workflow_run_id` instead of its name.